**What should my handler do with a "Program status updated" event? Sketch the flow, please.**

That Claude Console name corresponds to the organization webhook event `user_profile.program_status_updated`, available only on Claude Platform. It means a customer's Enterprise Frontier Safeguards (EFS) status might have changed, not that it definitely did. The flow:

1. Read `data.user_profile_id` from the event.
2. Retrieve the user profile with that ID.
3. If the request returns a 404 error, the user profile was deleted.
4. Otherwise, act on the profile's `programs.efs` (C#, Go: `Programs.Efs`) as your scheduled check would.

The retrieved status can be newer than the event. Handle duplicate events and verify signatures as for any organization webhook, and keep scheduled checks, since these events don't report every change.